A community gardening forum logs members in with Claude accounts, and members approved `openid email profile offline_access`. A periodic check only needs to confirm identity, so the developer would like a slimmer result there, but worries that asking for less once will lose the name and address for good.

Signing in with Claude, a Beta Service, lets a refresh request carry a narrower `scope`, provided it lists only scopes that the person approved:

```
grant_type: refresh_token
refresh_token: <current refresh token>
scope: openid
```

Narrowing is reversible. A refresh that omits `scope` gets every approved scope that is still turned on for the app, and this works after an earlier, narrower refresh as well. When the forum needs the member's email address again, it leaves `scope` out of the next refresh.